**Q: Three features on my checklist before I add async tools to a Claude app: forced tool use, swapping tools mid-chat, and inference hooks. Verdicts?**

For the Claude Messages API with async tools (tools whose calls can return results later):

* **Forced tool use** is supported where the model and the thinking setting allow forced tool use. Be ready for a forced choice to pick the wait tool, the tool that Claude calls to wait on async calls.
* **Mid-conversation tool changes**, meaning adding or withdrawing a tool, are supported. Adding the wait tool late is a separate matter: it changes `tools` and invalidates the prompt cache, so declare it on the first request.
* **Inference hooks** are available only to Claude Enterprise organizations.